The `reason` field appears in responses from the Compliance API endpoint Retrieve local session messages (GET `/v1/compliance/apps/sessions/local/{local_session_id}/messages`). Each message has a `provenance` field that says where its content came from. When `provenance.type` is `content_unavailable`, the `content` array is empty and `reason` is a string explaining why. The documented values are `not_captured`, `client_aborted`, `cmek_key_revoked`, `retention_elapsed`, `oversize` and `not_yet_available`. Callers should tolerate values they do not recognize.